**The retry matters more than the token**

When a Claude response ends with `stop_reason: "refusal"`, it may come with a credit token that accompanies the retry on a fallback model. Should that token fail, the retry is not failed along with it. This tolerance comes from how the beta client-side refusal fallback middleware in the Claude SDKs submits the token: it uses `mode: "best_effort"`.